Timeouts are the risk when a Zoom Team Chat bot finishes slow work before answering a webhook. The recommended fix reverses the order, so the 200 response is sent first and the long task runs afterward without being awaited:

```javascript
app.post('/webhook', (req, res) => {
  res.status(200).json({ success: true });
  longRunningProcess().catch(console.error);
});
```

The older approach, which puts `await longRunningProcess();` ahead of the response, is what the Zoom plugin for Claude calls synchronous webhook processing. Its Team Chat samples reference marks that pattern as deprecated.